A team building a freight-tracking chatbot lets Claude look up shipments through the company's own functions. Before a code review, the lead wants a checklist of everything the integration must get right.

The Claude API's tool-use protocol, the exchange through which Claude requests a function call and receives its output, has five pieces:

1. `tool_use` blocks carry Claude's request: the tool name, a unique `id` and the structured `input`.
2. `tool_result` blocks carry the output that the application sends back.
3. `tool_use_id` matching links each result to the `id` of its call.
4. `stop_reason` checking tells the code whether a tool is wanted; the value is then `"tool_use"`.
5. `is_error` signaling marks a result as a failure with `is_error: true`.

The reviewer can trace one shipment lookup through the code and confirm each piece, including a lookup that raises an exception.